**Q: I work in sales and have never opened a design program in my life. I assumed Claude Design was a tool for professional designers. Should I leave it to them?**

Anthropic says otherwise. Its page for the webinar "Getting Started with Claude Design" opens with the line: "You don't need to be a designer to build a polished, on-brand deck, one-pager or prototype." Claude Design is presented there as something people without design training can use for those three kinds of deliverable. The on-brand part depends on one setup step, importing the company's design system, which Anthropic says keeps every deck, doc and graphic on brand with no designer in the loop.